**I heard thinking prefix checks are an Opus-only thing. We run Sonnet and Haiku, so not our problem?**

That's mistaken. The prefix check, which verifies that `system`, `tools`, and earlier messages haven't changed since a returned thinking block was produced, is a stable feature with nine supported models across five families:

- Fable: `claude-fable-5-2`, `claude-fable-5-1`
- Mythos: `claude-mythos-5-2`, `claude-mythos-5-1`
- Opus: `claude-opus-5-6`, `claude-opus-5-5`
- Sonnet: `claude-sonnet-5-6`, `claude-sonnet-5-5`
- Haiku: `claude-haiku-5-5`

If your Sonnet traffic goes to Claude Sonnet 5.6 or 5.5, or your Haiku traffic goes to Claude Haiku 5.5, requests that send thinking blocks back are in scope. Compare your configured model IDs with this list.